**Briefing: subagents and custom agents in Claude Code 2.1.349**

*For:* people who run subagent-heavy sessions and people who operate a self-hosted runner.

*Background:* a subagent is an agent that works within a Claude Code session, and several can run at the same time. Version 2.1.349 touched them in four places.

**Concurrency.** A session now allows 64 subagents at once by default, up from 20. With 4 GB of memory or less, the default is 32. An environment variable sets a different limit, as in this example that keeps the earlier number:

```bash
export CLAUDE_CODE_MAX_CONCURRENT_SUBAGENTS=20
```

**Blocked commands.** Auto mode is a permission mode that can block a command. When Claude Code is connected to Anthropic directly, auto mode now also asks you about a command it blocked in a subagent. The question comes once that subagent has finished.

**Agent names on the self-hosted runner (breaking).** Sessions without workspace trust ignore a repository's agent if its name matches a built-in one, such as `Explore`. The agent's tool and turn limits are ignored along with it. The remedy is to rename the agent.

**Idle release on the self-hosted runner.** The `--release-idle-session-min` option now also releases a session that is waiting at a nested subagent's permission prompt. Operators should save uncommitted changes in a `post-session` hook.

*Actions:* look for repository agents with built-in names, and confirm that a `post-session` hook saves uncommitted work.